Lucía stores Plugin details for her design agency's internal catalog in a column sized for 500 characters, matching the limit she knows from manifests. After one upload, the returned description overflows the column.

In the Claude Plugins API for Claude Enterprise organizations, 500 characters is the limit on `description` in an uploaded manifest, and a description that the manifest takes from a `SKILL.md` is cut to its first 500 characters. The `PluginVersion` object returned by Create Plugin Version (`POST /v1/organizations/plugins/{plugin_id}/versions`) can hold a longer value. If the manifest's description is the first 500 characters of exactly one distinct skill `description` in `components`, the list of what the version contains, that skill's `description` is returned instead.

Lucía widens the column beyond 500 characters and allows null, which is returned when the manifest declares no description.